Re-explaining a company's deal-breakers, contract standards, and review criteria for each new agreement is avoidable in Claude. After a single upload, those materials carry over to later contract reviews, provided that the reviews take place inside the same project. The feature that makes this possible is Projects, where Claude keeps uploaded context available for each project chat.